**Q: What does the `ip-legal` portfolio skill do with an asset in a country whose maintenance rules it doesn't know?**

It hands the question to the foreign associate instead of computing a date. For an asset whose jurisdiction rules are unknown, the `/ip-legal:portfolio` skill in Anthropic's claude-for-legal repository tells Claude to do three things during initialisation: add a stub under `custom_rules`, the register block for jurisdictions that aren't built in; flag the asset `agent_managed: true`; and attach a TODO to confirm with the foreign associate. The initialisation summary then counts such assets on the line labelled "Agent-managed / jurisdiction TBC".